Beta headers on Claude Platform give a developer access to experimental features and to new model capabilities ahead of their inclusion in the standard API. Threshold compaction is one example. This feature, which summarizes older conversation context once a token threshold is reached, is in beta, and using it on the Messages API requires the beta header `compact-2026-01-12`.